**`claude plugin validate` for subagent files**

`claude plugin validate` can check a Claude Code `agents` directory, the folder that holds custom subagent definition files, before you start a session. Run against a path such as `.claude/agents` or `~/.claude/agents`, it finds files whose frontmatter doesn't parse. Two limits apply. The check covers the named directory and nothing else, so each location needs its own run. A file with frontmatter that parses but lacks a `name` field also goes unflagged.

```bash
claude plugin validate .claude/agents
claude plugin validate ~/.claude/agents
```